**Q: I always pick whichever model sounds strongest and skip the comparison. Any reason not to do that with Claude Fable 5.2?**

Yes: Claude Fable 5.2 isn't the recommended starting point for most workloads. The suggested order on the Claude API runs like this:

1. Build on the latest Claude Opus model.
2. Run your evals, the tests that measure output against your own requirements.
3. If results fall short, raise the effort on the Claude Opus model and evaluate again.
4. Move to Claude Fable 5.2 (`claude-fable-5-2`) when the Claude Opus model at higher effort still misses your requirements.

Step 3 is easy to skip. A miss at lower effort doesn't yet make the case for Claude Fable 5.2, which is aimed at demanding reasoning and long-horizon agentic work.